`name` and `title` on a `ResourceLink` serve different readers in the Model Context Protocol (MCP) schema version 2026-07-28. The required `name` is intended for programmatic or logical use. The optional `title` is a human-readable label for UI and end-user contexts. When `title` is missing, `name` should be displayed. `Tool` is the exception: there `annotations.title`, if present, should be given precedence over `name`.

```json
{
  "type": "resource_link",
  "uri": "file:///project/src/main.rs",
  "name": "main.rs",
  "title": "Main program"
}
```